Fallback credit, a beta feature of the Claude Messages API (`fallback-credit-2026-07-01`), reduces the cost of retrying a refused request on another model through a token returned with the refusal. Three situations call for it. The first is an application that implements its own retry after a refusal. The second is a workload that caches long conversations or system prompts. The third is a case where the fallback model should continue an answer rather than begin it again.